# Worked Example: Investigating an Unfamiliar Claude Login

Priya opens the Active sessions list in her Claude account, which shows every device and browser where the account is logged in. She sees three entries and examines them one at a time.

**Entry one** carries the Current session badge. That badge identifies the session she is using at this moment, so it is accounted for.

**Entry two** reads "Chrome on macOS" in its Device and browser field, which reports the browser and operating system used for the session. Priya uses Chrome on a Mac at home. The Location field names a town next to hers. Claude estimates location from the IP address and the value is approximate, so with a device she knows and a place close by, she recognizes this session as her own.

**Entry three** shows a browser and operating system that match nothing she uses, along with a location she does not recognize.

A session from an unrecognized location, or from a device the account holder does not use, should be terminated right away. Priya does so:

1. She clicks the three-dot menu (⋮) next to the third entry.
2. She selects "Log out."
3. She confirms in the modal that appears.

That device is now logged out of her Claude account. The action does not log it out of Claude Code.

One step remains for her to weigh. After finding an unfamiliar session, a user should consider changing their password, and Priya decides to change hers.